`content_block_start` is the event that opens each content block in a Claude Messages API stream, and a tool-use response can contain more than one of them in sequence. In a `claude-opus-5` weather example, the block at index 0 is `text` that builds up to "Okay, let's check the weather for San Francisco, CA:", and the block at index 1 is the `tool_use` call.

```sse
event: content_block_start
data: {"type":"content_block_start","index":0,"content_block":{"type":"text","text":""}}

event: content_block_start
data: {"type":"content_block_start","index":1,"content_block":{"type":"tool_use","id":"toolu_01T1x1fJ34qAmk2tNTrN7Up6","name":"get_weather","input":{}}}
```

The text deltas and `content_block_stop` event that fall between these two are left out here.